# Design note: managing models and environments for Claude Tag channels

**Context.** An internal tool assigns models and environments to Slack channels through the Claude Tag API, a beta limited to Claude Enterprise organizations.

**Model field.** `model` sets the default model for new sessions and for running ones, so a change isn't limited to future sessions. The tool accepts a model ID or a model line such as `opus`, caps input at 128 characters, and offers choices that the organization can use with Claude Tag. The nearest level's value applies, checking the channel, then its workspace, then the organization's Slack defaults. When none sets it, the value is `null`, which the tool displays as the product's default model.

**Environment field.** `environment_id` determines where sessions run. Two kinds of ID are valid: an active environment, prefixed `env_`, and a self-hosted runner pool, prefixed `ccpool_`. The nearest level wins here too, with `null` when no level sets it.

**Write errors.** The tool shows different messages for two failures. A `404` means that the organization has no such environment or pool. A `400` is what an archived environment returns. Restricted pools fall under separate rules and are outside this design.

**Stale values.** Validation of both fields happens only at write time. If an environment is archived a month after it was assigned, or the model changes, API responses keep returning the stored value. The tool therefore labels these fields as stored values and doesn't treat their presence in a response as proof that they're still valid.